**Where did the screenshots and PDFs go?**

*A user pasted a screenshot into Claude Code on their laptop. The Compliance API transcript has only `[image content not shown]`. Can the transcript give me the file?*

Not from the local session messages endpoint. In these transcripts, which Claude Enterprise organizations can retrieve, images, PDFs, and other binary or structured blocks aren't returned. Each one is swapped for a `text` block following the pattern `[<block type> content not shown]`, with `truncated` set to `true`:

```json
{
  "type": "text",
  "text": "[image content not shown]",
  "truncated": true
}
```

The placeholder tells you that a block existed and names its type, but it carries none of the original content. Your handler receives it as a regular `text` block rather than as an image or document block.